**Tool permissions** for Claude's Google Calendar connector control each tool separately. To find them, go to claude.ai/customize/connectors/yours and select **Google Calendar**. Tools that make changes start at **Needs approval**. **Always allow** lets Claude use that tool without asking until you select **Needs approval** again, and **Blocked** turns the tool off. In the **Auto** permission mode, Claude can use a Needs approval tool without asking unless an automated check flags the action as risky. On Team and Enterprise plans, Claude can still ask at Always allow.